A cleanup pull request for a music-production assistant alphabetizes its action definitions, so `adjust_tempo` now precedes `export_stems`. A teammate blocks the deploy, fearing that open sessions will lose Claude's earlier reasoning.

The worry concerns preserved thinking on the Claude API, whose prefix check asks whether the conversation before a replayed `thinking` block is unchanged. That check compares the `tools` array as a set keyed by name, so position in the array carries no weight and the sorted list can ship:

```python
tools = sorted(tools, key=lambda t: t["name"])
```

This holds only while the tools themselves are unchanged. The review should confirm that the cleanup reordered entries without also touching a tool's name, description or `input_schema`.